Drawing up next year's staffing plan, a head of engineering asked whether coding agents shorten big projects as well as small tasks. One data point comes from Anthropic's case study on Optiver, a trading firm that builds with Claude Code. Optiver's systems must connect to each exchange where it trades, and that connectivity has to be built and maintained. With Claude, developer time on certain large-scale exchange connectivity projects fell from about two years to 60 to 90 days. The comparison is with a year earlier, and it is measured in developer time. It applies to certain large projects and is separate from Optiver's figure for a single new exchange connection, which went from four weeks to about one.